Token Counting and Models are two Claude API components that give a program information to work with. The Token Counting API counts the tokens in a message before it is sent, which helps the developer manage costs and rate limits. The Models API lists the available Claude models and their details. The first is a `POST` request and the second a `GET` request:

```http
POST /v1/messages/count_tokens
GET /v1/models
```